**How to run a security review from the terminal with Claude Code**

The `/security-review` command in Claude Code performs an ad-hoc security analysis of a codebase before code is committed. When Anthropic announced it on August 6, 2025, it was available to all Claude Code users, as was the companion GitHub action for security reviews.

**1. Update Claude Code.** Move to the latest version before using the command.

**2. Run the command in the project directory.** Inside Claude Code, enter:

```
/security-review
```

**3. Read the findings.** Claude searches the codebase for potential vulnerabilities and returns detailed explanations of any issues found. The command relies on a specialized security-focused prompt, and the common vulnerability patterns it checks for include these:

- SQL injection risks
- Cross-site scripting (XSS) vulnerabilities
- Authentication and authorization flaws
- Insecure data handling
- Dependency vulnerabilities

**4. Ask for fixes.** Once issues have been identified, you can ask Claude Code to implement a fix for each one. Anthropic says this keeps security reviews in the inner development loop, so that issues are caught early, when they are easiest to fix.

**5. Customize the command if you want to.** Users can build their own version of `/security-review` by following the documentation.